Rather than guess at permissions, the cloud admin for a catering marketplace started drafting an access policy from scratch so that the menu agent's server could read and write its secrets and nothing else.

That draft isn't needed. The archive of the self-hosted Claude Managed Agents server has an `iam/` directory with a file for each secret manager. The aim is one identity for the server, confined to the `prefix` set in `secret_store`, the name prefix under which it writes the secrets of vault credentials.

* **AWS Secrets Manager:** fill in the placeholders of `aws-secrets-manager-policy.json`, then attach the policy to the identity that the server runs as.
* **HashiCorp Vault:** do the same with `hashicorp-vault-policy.hcl`.
* **Google Cloud Secret Manager:** run the commands found in the comments of `gcp-secret-manager-role.yaml`.

That identity reads the whole prefix. After any policy change, the admin should run `cma-server validate-store`.